**My fix cleared the failures I looked at and nothing else**

*So here's a puzzle. The analyzer went through failing transcripts from my Claude app's eval, we patched the prompt, and those cases now pass. The held-out cases score what they did before. Should I push the same idea harder?*

No. In eval hill-climbing, a gain on the train split (the cases the analyzer read) with no gain on the test split means the change overfit: it was shaped around those particular cases. The result that matters at the end is the test-set delta against your starting point, and this edit didn't move it. Revert the change, then spend the next round on a different angle to the problem.